**Troubleshooting: "Access restricted by network policy" from a Managed Agents sandbox**

*Applies to:* Claude Managed Agents (beta, header `managed-agents-2026-04-01`), cloud sandboxes with `limited` networking.

*Symptom.* A script that the agent runs in the sandbox calls the Messages API and receives a 403 error with this message:

```text
Access restricted by network policy. Contact IT Administrator.
```

The key is valid, and `api.anthropic.com` appears in the sandbox's `allowed_hosts` list (`allowedHosts` in Java and PHP, `AllowedHosts` in C# and Go).

*Cause.* The Claude API rejects certain calls made from limited sandboxes. Allowing the host lets code reach the API, which is the condition under which these restrictions apply, and it does not exempt the call from them. This particular 403 is what a Messages API call returns when its key belongs to a Claude organization other than the one running the session. Other restricted calls can return a 400, 403, or 404 error, so a different status code does not rule the restrictions out.

*Fix to avoid.* Do not swap the other organization's key for an API key or access token from the session's organization, meaning the organization that runs the session.

*Fix.* Find the call in the sandbox code and move it so that it is made outside the sandbox.

*When moving is impossible.* Check whether you can trust the organization that owns the credential. API keys and access tokens from your trusted organizations are not treated as coming from another organization. The one exception is a call that triggers a Claude Code routine, where trust does not change how the credential is counted.